Your own outgoing requests are where to look for edits that invalidate Claude thinking blocks on preserved-thinking models like Claude Fable 5.2. Comparing each Messages API request with the one before it works whatever shape the response takes, and the migration script `prefix_diff.py` performs that comparison. Responses then corroborate the finding. In ascending order of reliability they offer the 400 text of `error` mode, the unpublished `anthropic-thinking-prefix-mismatch` header when it appears, and at the top the contractual `input_transformations` body field, returned under the beta header `thinking-binding-controls-2026-08-01`.